**Two small Go helpers for repository mounts in Claude Managed Agents**

Suppose a service starts Claude Managed Agents sessions over a varying set of GitHub repositories and sometimes receives a new GitHub token. Two functions built on the Go SDK's `client.Beta` namespace cover both jobs.

The first produces one session resource, meaning one mounted repository. A session accepts several repositories, one `OfGitHubRepository` entry apiece, so the caller invokes the helper once per repository:

```go
func repoMount(url, path, token string) anthropic.BetaSessionNewParamsResourceUnion {
    return anthropic.BetaSessionNewParamsResourceUnion{
        OfGitHubRepository: &anthropic.BetaManagedAgentsGitHubRepositoryResourceParams{
            URL:                url,
            MountPath:          anthropic.String(path),
            AuthorizationToken: token,
        },
    }
}

resources := []anthropic.BetaSessionNewParamsResourceUnion{
    repoMount("https://github.com/org/api", "/workspace/api", apiToken),
    repoMount("https://github.com/org/cli", "/workspace/cli", cliToken),
}
```

Every entry has its own `URL`, `MountPath` and `AuthorizationToken`. The slice goes in the `Resources` field of `anthropic.BetaSessionNewParams`.

The second helper swaps the token on a session that already exists. It is written as a closure over `client` and `ctx`:

```go
rotateRepoToken := func(sessionID, resourceID, token string) error {
    _, err := client.Beta.Sessions.Resources.Update(ctx, resourceID, anthropic.BetaSessionResourceUpdateParams{
        SessionID:          sessionID,
        AuthorizationToken: token,
    })
    return err
}
```

`Resources.Update` is addressed by resource ID, with the session named in `SessionID`. To obtain the resource ID, call `client.Beta.Sessions.Resources.List(ctx, session.ID, anthropic.BetaSessionResourceListParams{})` and read `ID` from an element of `Data`. With a single mounted repository, `listed.Data[0].ID` is the value. With several, pick the element for the repository whose token changed.

Neither helper handles MCP credentials. The agent declares each MCP server by name and URL without auth, and the session supplies credentials for those URLs by attaching vaults (credential stores) with `VaultIDs: []string{vault.ID}`.